**I heard MCP's switch to JSON Schema 2020-12 was a breaking change and all my tool schemas need rewriting. True?**

Not as stated. SEP-1613, the Model Context Protocol (MCP) proposal created on 2025-10-06, described the 2020-12 default as technically a clarification rather than a breaking change. Existing schemas without a `$schema` field default to 2020-12, servers can add an explicit `$schema` during the transition, and basic schemas using `type`, `properties` and `required` work across versions.

The exception is schemas that assumed draft-07 by default. Those using `dependencies` or positional array validation may need migration to 2020-12 features. SEP-1613 is preserved as a historical record, so check the current MCP specification and its changelog for what applies now.